A property manager, Olu, has a tenancy agreement ready and wants an assistant to get it signed. The landlord he works for asks, a little warily, whether the software would be putting names on contracts by itself.

With the PaperOffice plugin in the Claude marketplace, it would not. PaperOffice's listing says "Signatures stay with people". Requesting e-signatures is one of the things Claude can do with documents in a PaperOffice account, and its part is sending the signing request. The signer then signs on the signing page, using an SMS code.

So Olu can ask Claude to request a signature on the agreement, and the tenant completes the signing personally on that page. Claude sends the request acting as Olu, within his existing PaperOffice permissions and workspace rules.